To save a few lines, the developer of a service that submits homeowners' rebate forms builds one approval function at server startup and hands it to every session. Remembered approvals now pile up in a set that all customers share.

The browser toolset, in beta in the Claude Python and TypeScript SDKs and used here with `claude-fable-5`, calls a `confirm` callable before each action. When that callable remembers approvals, build it with a factory, `make_confirm()` in Python or `makeConfirm()` in TypeScript. Every invocation yields a callable that has approved nothing yet.

```python
def make_confirm():
    granted = set()  # new and empty on each call

    def confirm(context) -> bool:
        ...  # ask the user, record approvals in granted

    return confirm

def toolset_for_user(backend):
    return MyBrowser(backend, confirm=make_confirm())  # your driver class
```

Invoke the factory once per toolset, and never let two users share a toolset.